**Need the sandbox to hit our apex domain plus `docs.` and `cdn.` subdomains. One entry or several?**

Two entries do it. In a `limited` Claude Managed Agents (beta) environment, each `allowed_hosts` item is either a bare hostname or a wildcard pattern. The bare form `example.com` matches that exact host and nothing under it, while `*.example.com` matches every subdomain but misses `example.com` itself. List both, without any URL scheme, port or path. In Python:

```python
environment = client.beta.environments.create(
    name="site-checker",
    config={
        "type": "cloud",
        "networking": {
            "type": "limited",
            "allowed_hosts": ["example.com", "*.example.com"],
        },
    },
)
```

The wildcard already covers `docs.example.com` and `cdn.example.com`.